# Acceptance checklist for a `/claude-api hillclimb` result

Use this list when a teammate proposes a cheaper Claude configuration found by the Claude API skill in Claude Code.

**1. Did the commands run in order?** `/claude-api cost-optimize` comes first: it profiles token use and applies the cost levers in sequence, beginning with caching. `/claude-api hillclimb` follows, run from the directory that holds the evaluation, and searches for a cheaper configuration.

**2. Was a split held out?** The search must never read the held-out tasks, and it judges adoption on them. This confirmation step exposes a change that fits only the tasks the search saw. In Anthropic's measurements it caught prompt edits of that kind.

**3. Was the baseline repeated before the first change?** Identical runs of one starting configuration differed by several tasks in Anthropic's measurements. The repeats supply a noise bar for the adoption gate, the test that decides whether a change is kept.

**4. How wide is the quality margin?** Anthropic's first search on tau2-bench retail, on earlier models, began at Claude Opus 5 and arrived at Claude Sonnet 5 at `low` effort, 61% cheaper and within 2 points. That pass rate stayed inside the preset band by only a fraction of a task and finished below the stricter floor the search applied to its own verdicts.

**5. If effort was lowered, what did it cost in score?** Effort (`low`, `medium`, `high`) is a tradeoff. On long coding tasks in Anthropic's tests, `medium` cost about 30% to 52% less than `high`, and `low` about two thirds less. Scores fell by up to 34 points depending on task and model, and by 3.3 on one research agent. As an alternative, re-running only failures at higher effort cost about 40% less than all-`high` at an equal or slightly better pass rate, with a second attempt on failed tasks.